**Per-runner filesystem isolation in Claude Code self-hosted environments**

Per-runner filesystem isolation gives each runner process its own working directory, which no other process on the host can read or write. It also makes three things read-only to the session: the `--hooks-dir` directory, the wrapper script, and the host's `~/.claude/`. Either build them into the image or mount them read-only. Self-hosted environments, which run Claude Code cloud sessions in your network, are in public beta on Team and Enterprise plans.